List Connector RBAC Roles is a beta endpoint in the organization connectors part of the Claude API. It takes a single Connector, named by `connector_id` in the URL path, and lists what each of the organization's RBAC Roles grants for that Connector. RBAC stands for role-based access control. The request uses the GET method:

```
GET /v1/organizations/connectors/{connector_id}/rbac_roles
```